**Q: My understanding is that asset-comps treats a projected launch date as an estimate and won't state unsourced findings as fact. True?**

True on both counts. The synthesis phase of asset-comps, in the anthropics/life-sciences repository, tells Claude to label launch timing and other projections as estimates and to say what they rest on, because only stated dates count as facts. A finding that lacks a source has two permitted outcomes. It is left out of the competitive map, or it is stated as unverified in Gaps, the section covering what couldn't be found, verified or searched. Presenting it as fact is ruled out.